**Why a long task uses more than a short question**

Asking Claude to research tools and write up a comparison will generally consume more than asking one quick question, because extended agentic work that searches the web, runs code, or produces files tends to be heavier. In the Claude experience where Cowork and chat are combined, both kinds of request count toward the plan's usage limits, as does everything else done with Claude. That experience reaches Pro, Max, and Ultra accounts in stages, and Team and Enterprise plans where Chat and Cowork unified is on.